The owner of a perfume label has a design patent on her bottle's shape and finds a lookalike on store shelves. She asks her lawyer whether the patent is the only angle. The infringement-triage skill in the ip-legal plugin of anthropics/claude-for-legal notes that the same ornamental-shape facts are usually also a trade dress question under Lanham Act §43(a), 15 U.S.C. §1125(a). Product configuration trade dress has two requirements. It needs secondary meaning, under *Wal-Mart Stores, Inc. v. Samara Bros., Inc.*, 529 U.S. 205 (2000). It must also be non-functional, under *TrafFix Devices, Inc. v. Marketing Displays, Inc.*, 532 U.S. 23 (2001). The skill tells Claude to flag trade dress as a parallel track because the tests are different but the evidence overlaps. The lawyer decides whether to pursue either track.